A product manager asks Kwame to add two AI features to the team's Windows meeting app, one for summaries and one for queries, and he has to find where they live. In the Zoom Windows Meeting SDK both sit under AI Companion. The Zoom plugin's singleton-hierarchy guide gives the route: from `IMeetingService`, call `GetMeetingAICompanionController()` to get the `IMeetingAICompanionController`, a Level 2 controller that has Level 3 helpers beneath it.

AI Smart Summary is reached by calling `GetMeetingAICompanionSmartSummaryHelper()` on that controller. AI Query is reached by calling `GetMeetingAICompanionQueryHelper()` on the same controller.

If Kwame meets older code that uses `IMeetingSmartSummaryController` or `IMeetingSmartSummaryHelper`, those are deprecated. Their replacements are `IMeetingAICompanionController` and `IMeetingAICompanionSmartSummaryHelper`.